**How do I save Claude Code plugin options from a script?**

*I need to set `api_url` on a plugin non-interactively. Do I have to resend every other option too?*

No, options you leave out keep their saved values. Write a JSON object that maps option keys to single-line string values into a file. For example, `values.json` could contain:

```json
{"api_url": "https://example.com"}
```

Then pass that file on stdin with the `--values-stdin` flag:

```bash
claude plugin configure formatter@my-marketplace --values-stdin < values.json
```

Swap `formatter@my-marketplace` for your own plugin's full id, exactly as `claude plugin list` shows it. The `claude plugin configure` command requires Claude Code v2.1.285 or later, and you restart Claude Code to apply the saved configuration.